**My CLAUDE.md says to run prettier after every edit. I suspect that should really be a hook. Am I right?**

You are. Anthropic's June 18, 2026 article "Steering Claude Code" flagged "Every time X, always do Y" instructions in CLAUDE.md as a sign to move them elsewhere, and it used running prettier after every edit as an example. For behavior that should happen reliably, it advised a hook in `settings.json`, meaning a handler that fires on a Claude Code event such as a file edit. Its reasoning was that "The model choosing to run a formatter is different from the formatter running automatically."